**Remote Control reconnection and `/remote-control` in Claude Code**

Remote Control, which connects a Claude Code session to phones and claude.ai/code, began retrying for about 30 minutes after a network blip in version 2.1.232 (August 13, 2026). It also stopped dropping after a few blips spread across an hour. In the same release, resuming a conversation no longer silently took Remote Control from another Claude Code on the same machine that still had it; running `/remote-control` there moves it.